**Q: Besides the billing rules themselves, what supporting data does the `anthropics/healthcare` fraud-detection skill draw on, and what is each set for?**

Anthropic's skill calls this supporting data "enrichment" and lists three sources. ICD-10-CM supplies code validity and description, and comes from NLM Clinical Tables. CMS Coverage (LCD/NCD) is a medical-necessity policy index; it is cached, and it feeds adjudication for D4, one of the detectors whose findings require judgment in the Adjudicate stage. The NPI Registry supplies provider taxonomy and status. The skill's deterministic pipeline reads enrichment from local cached files fetched by `scripts/fetch-enrichment.js`.